Skills and Projects in the Claude apps differ in what they hold and in when Claude loads it. A skill is a task-specific procedure, and Claude loads it when a request matches. A Project holds background knowledge, which is always loaded in that project's chats. Skills are therefore loaded conditionally, based on the request, while Project knowledge is present in every chat inside the project.